**Q: We want to build out a glossary in Qlik. What tools does Claude get for that?**

Qlik MCP, the integration behind the Qlik listing in the Claude Marketplace, connects Claude to a Qlik Cloud tenant, and its tools include these five for glossaries:

```
qlik_create_glossary
qlik_create_glossary_category
qlik_create_glossary_term
qlik_create_glossary_term_links
qlik_delete_glossary_term
```

Four of the five are create tools, and their names cover the glossary itself, a glossary category, a glossary term and glossary term links. The fifth, `qlik_delete_glossary_term`, is named for deleting a term. Glossary terms are one of the governed assets that the listing says users can manage, together with master dimensions and measures.